Claude can ask for two things through the Claude API bash tool: a fresh shell or a command run. Python code tells them apart while iterating `response.content`, looking at blocks with `type == "tool_use"` and `name == "bash"`. A request for a fresh shell shows up as a truthy `content.input.get("restart")` and is answered with text such as "Bash session restarted". Otherwise the result is the output of running `content.input.get("command")`. The session class's restart method, where `__init__` launches bash, is short:

```python
def restart(self):
    self.process.kill()
    self.process.wait()
    self.__init__()
```